**`/plugin install` for a code intelligence plugin**

The `/plugin install` command adds a code intelligence plugin, which connects Claude Code to a language server, from a terminal. Run `claude` and enter this at its prompt, replacing `typescript-lsp` with your language's plugin:

```
/plugin install typescript-lsp@claude-plugins-official
```

A panel opens; select **Install for you (user scope)**. The install is done when `Plugin is now active.` appears.